Lookalike search is the Common Room prospect skill's procedure for a request to "find companies like [X]". Claude is told to look up the reference company in Common Room first. If it isn't there, Claude tries Common Room's Prospector, and turns to web search only when Prospector returns nothing. From what it finds, Claude extracts industry, employee range, tech stack, funding stage and geography, proposes those as filter criteria, and has the user confirm which ones matter before the search is run.